**Q: New Zoom App. Which SDK version?**

Use `@zoom/appssdk` version `^0.16.26`. That is the recommendation for new projects in the zoom-apps-sdk skill, which ships in the partner-built Zoom plugin in Anthropic's anthropics/knowledge-work-plugins repository. `@zoom/appssdk` is the NPM package of the Zoom Apps SDK, which provides JavaScript APIs for web apps running in Zoom's embedded browser. The same version, `^0.16.26`, is what the skill lists for Zoom's Hello World sample, `zoomapps-sample-js`. The other official samples with a version listed use earlier ones, such as `0.16.0` for `zoomapps-advancedsample-react`. If you later upgrade an existing app, the skill keeps SDK version upgrade notes in `troubleshooting/migration.md`.